A structured audit trail was unavailable from NVIDIA OpenShell 0.1.2 under its docker driver, and nothing in the logs reported a failure. After running `openshell settings set --global --key ocsf_json_enabled --value true`, creating a sandbox and sending a network request from it, testers saw the supervisor print `OCSF JSONL logging toggled`. Neither container held a file matching `/var/log/openshell-ocsf.*.log`. The openshell-policy reference implementation in the anthropics/claude-quickstarts repository records this as issue 1, "OCSF JSON is never written under the docker driver".